Halfway through building an aquarium-care app, Liesel wants a quick look at how Claude answers a question about cloudy tank water. Scaffolding a project for a single question feels excessive, and her terminal is already open.

The `ant` CLI, Claude Platform's command-line tool, sends a request to the Messages API with `ant messages create`:

```bash
ant messages create \
  --model claude-opus-5-6 \
  --max-tokens 1000 \
  --message '{
    role: user,
    content: "Why might a new freshwater tank turn cloudy?"
  }'
```

The CLI prints the JSON response, with the answer in the `text` field of a block inside `content`.

Liesel authenticates with an API key, not a CLI sign-in. The command works for her too, since the CLI reads `ANTHROPIC_API_KEY` automatically, but she has to install the CLI first. On macOS, Linux or WSL, this script does that:

```bash
curl -fsSL https://platform.claude.com/install/ant.sh | sh
```